Before bumping dependencies, the maintainer of a hotel concierge bot lists what could change. One item is provisioning code, written during a preview, that registers the team's tracing endpoint with Claude. He hopes that leaving the calls where they are will preserve the old response format.

It won't. In upgraded versions of the Anthropic SDK and CLI, the telemetry destination methods under `beta` remain, but they send no `anthropic-beta: telemetry-destinations-2026-08-11` header. They therefore return only the new field names, such as `delivery_health.traces.last_success_at`. A destination is the OTLP endpoint and credentials that the Claude API uses to deliver OpenTelemetry spans.

The migration path is to upgrade, move the calls out of `beta`, and read the new names. In Python, with admin credentials:

```python
client = anthropic.Anthropic()

destination = client.organization.telemetry_destinations.create(
    endpoint_url="https://gateway.example.com/otlp",
    headers={"authorization": "Bearer YOUR_OBSERVABILITY_API_KEY"},
    traces={"content_mode": "metadata_only"},
    workspaces={"type": "all"},
)
```